`slack_channel` and `slack_parent_channel` are two source levels under `items.sources.model` and `items.sources.reply_mode` in the `anthropic_beta_claude_tag_slack_workspaces` data source of the Anthropic Terraform provider. A source level names where a workspace's setting comes from. Each of the two holds a read-only string named `slack_channel_id`. Under `slack_channel` that string is the channel's identifier, and under `slack_parent_channel` it is the parent channel's identifier. Both values start with `slch_`.